**Q: I'm new to this. What access do I need before Binder Gauntlet will work for me, and how do I check that I have it?**

Binder Gauntlet is the `binder-gauntlet` skill in Anthropic's `anthropics/life-sciences` repository, used to design and check de novo miniprotein binders. Its guide lists four access prerequisites. Your organisation has to be approved under the program, and you have to belong to the group that holds the grant. The program's model must appear in the model selector on your surface. Finally, your declared use case, the statement of what work you are doing, has to cover this work.

Two Claude Code commands handle the check. Confirm the organisation first, then select the program's model by its ID:

```
/status
/model <id>
```